**Telling Claude Desktop on 3P which plugins a git repository offers**

After an administrator commits plugins to a git repository, the repository needs a catalog that lists them so it can serve as a plugin marketplace. The catalog uses Claude Code's marketplace format:

```json
{
  "name": "acme-internal",
  "owner": { "name": "Acme IT" },
  "plugins": [
    {
      "name": "expense-policy",
      "source": "./plugins/expense-policy",
      "description": "Answers questions about Acme travel and expense policy"
    }
  ]
}
```

Here the `plugins` array points to the `plugins/expense-policy` folder. Relative to the root of the repository, this JSON is saved as `.claude-plugin/marketplace.json`.